Claude for Google Workspace is an extension that puts a Claude sidebar inside Google Docs, Google Sheets, and Google Slides. From that sidebar, Claude reads the document, spreadsheet, or deck that is open and changes it directly. A user can draft new content, analyze what is there, restructure it, or restyle it without pasting text into a separate chat and copying the result back. The extension is in beta for Pro, Max, Ultra, Team, and Enterprise plans.